An insurance broker's renewal agent runs fine in one workspace, but when a developer copies the setup to a second workspace in the same organization, sessions do not run there. The code is identical.

The agent is built on Claude Managed Agents (`/v1/agents`, `/v1/sessions`, `/v1/environments`), and the organization's data settings can explain the gap. Anthropic's Claude Managed Agents service runs sessions only in some workspaces in either of two conditions:

- the organization is under Enterprise Frontier Safeguards (EFS ZDR), a zero data retention arrangement that is in beta
- Anthropic Human Review is turned off

Before debugging further, the developer should find out whether either condition applies and, if so, keep the agent in a workspace where sessions run. Sessions running in a workspace does not make Managed Agents eligible for EFS ZDR.